# Walking through the Wonder workflow

Wonder, a design plugin in the Claude marketplace, describes its workflow in three stages. They rest on Wonder MCP, the direct connection between Claude and the user's Wonder canvas.

1. **Bring product context onto the canvas.** This is the first stage in Wonder's listing. Once connected, Claude can inspect the existing designs, components, variables and documentation.
2. **Explore and refine UI.** Two of Claude's abilities fit this stage. It can create new screens and flows, and it can edit designs in place.
3. **Move approved designs back into production.** According to the listing, this last stage happens without rebuilding the designs.

## File, session and artboard tools

Seven tools in the Wonder plugin have names that concern files, sessions and artboards. For files there are `list_files`, `open_file` and `close_file`. For the session there is `finish_session`. For artboards there are `create_artboard`, `get_artboards` and `finish_artboard`.

A few details help in recalling the exact spellings. The names `list_files` and `get_artboards` are plural, while the other five are singular. Opening has a matching close in `open_file` and `close_file`, and creating has a matching finish in `create_artboard` and `finish_artboard`. The word "session" occurs in one tool name only, `finish_session`. Wonder's marketplace page gives these tools in alphabetical order, beginning with `close_file`, and does not assign them to particular stages of the workflow.